A failed `docker compose up` that leaves a self-hosted Claude Managed Agents server down can come from a misplaced setting. It can happen when an operator sets an environment variable for something that the settings file depends on and was meant to hold. Unless a page of the documentation directs you to use a variable, keep such a setting in the Compose stack's settings file, `compose.config.yaml`.